A consultant is hosting a kickoff with a client from another company, and Claude is on the call. She types a question in the chat and no reply appears there. She also wonders whether the client's comments will show up in the write-up.

This is how Claude Meetings, Anthropic's beta feature for adding Claude to video calls, handles calls with outside guests. Claude posts its notice in the call's chat but doesn't reply there. What guests say is included in the notes and transcript, so the client's remarks will be part of the record. Anthropic advises making sure everyone on a call is OK with being transcribed before adding Claude.